The prospect component of the RocketReach plugin takes a plain-English description of the user's ideal customer as its input. From that description it returns a ranked table of decision-makers, and the table comes with verified contact data, according to the Claude marketplace listing. The plugin that contains prospect works with Claude Code and Cowork.